**One turn or two? New messages in Managed Agents traces**

Suppose an agent in a Managed Agents session is working and reads another message. On most threads, the running turn closes and a fresh turn begins, so the OpenTelemetry trace shows the work split in two. When the thread uses async tools, no split happens, because the message joins the turn already in progress. Each of these turns is recorded by the Claude API as an `anthropic.session.turn` span.